A developer who maintains her company's internal tool server sees that sign-ins from Claude are being rejected, but "rejected" is too coarse to debug. She wants the exact code behind it.

In the Compliance API feed (`GET /v1/compliance/activities`), the `mcp_server_managed_auth_token_exchanged` activity reports token attempts for MCP servers under enterprise managed authorization (auto-connect). Its `error_subtype` field classifies the failure more specifically, when available. For an authorization-server rejection, it holds the OAuth error code that server returned:

```json
{
  "error_type": "authorization_server_rejected",
  "error_subtype": "invalid_grant"
}
```

For an identity-provider rejection, it holds the error code the identity provider returned. For a refused identity assertion, where none could be issued for the user and server, it holds a reason code. Values may be added over time, so she handles an unrecognized one as a generic failure.